**Background commands (Ctrl-b) in Claude Code**

Background commands arrived in Claude Code 1.0.71, released on August 7, 2025. Pressing Ctrl-b ran any Bash command in the background, which left Claude free to keep working while that command continued. The release highlighted dev servers and tailing logs as good uses. Both are processes that stay running instead of finishing quickly, so moving them to the background kept them from holding up the rest of the session.